**Q: Starting a fresh project on the Claude API. What's the minimum needed to turn on fast mode for Claude Fable 5.2?**

Add `speed: "fast"` to your Messages API request, and that's all. No beta header is required for Claude Fable 5.2 on the Claude API.

You may run into older code that sends `fast-mode-2026-02-01`. That header belongs to Claude Opus 5, where fast mode is in research preview and needs it. Leaving it on a Claude Fable 5.2 request does no harm, since such requests keep working. Claude Mythos 5.2, available only to organizations verified through Anthropic's verification programs, also supports fast mode in Messages API requests without the header.